**Claude Code opts out of telemetry automatically on Amazon Bedrock, so I don't need to do anything when it's embedded in a host platform either, correct?**

That depends on whether the host manages provider routing. Claude Code normally applies an automatic telemetry opt-out on third-party providers such as Amazon Bedrock, Claude Platform on AWS, Google Cloud's Agent Platform, and Microsoft Foundry. When a host platform that embeds Claude Code sets `CLAUDE_CODE_PROVIDER_MANAGED_BY_HOST`, signaling that it manages model provider routing, Claude Code skips that automatic opt-out. Telemetry then follows the standard `DISABLE_TELEMETRY` opt-out. If you want telemetry off in such a host-managed setup, opt out through `DISABLE_TELEMETRY` and don't count on the provider-based default.